To trace where the Zoom plugin's Probe SDK guidance comes from, look at five crawled Zoom documents and one outside check. Zoom's developer site, developers.zoom.us, supplies the Probe SDK get-started page, while marketplacefront.zoom.us supplies the index, Prober, Reporter and global reference pages. For external validation, the listed source is `zoom/probesdk-web`. All of this is written down in the Probe SDK source map, found at `partner-built/zoom-plugin/skills/probe-sdk/references/source-map.md` inside the partner-built Zoom plugin in Anthropic's knowledge-work-plugins GitHub repository.